`forceLoginMethod` and `forceLoginOrgUUID`, the two login keys in Claude Code managed settings, also block certain credentials. With either key set, a session authenticated by `ANTHROPIC_API_KEY`, `ANTHROPIC_AUTH_TOKEN`, or `apiKeyHelper` is blocked at startup. Cloud provider sessions are unaffected, with one exception: they are affected when one of those three credentials, or an API key saved by an earlier Claude Console login, is also present.